The aggregate score thresholds in the Brand Voice plugin map a generated brand guideline's overall numeric confidence to a level. That number is the weighted average of the guideline's section scores. A result of 0.85–1.0 is High, a result of 0.60–0.84 is Medium, and anything below 0.60 is Low. Brand Voice is a Tribe AI plugin for Claude Cowork, and these thresholds are part of its confidence scoring methodology.